Prompting anti-patterns, as described in Anthropic's September 2026 article "Reducing cost and improving performance with Claude Platform", include three kinds of instruction that can waste tokens with frontier Claude models. Verification rituals such as "double-check your work" or "verify twice before responding" are often taken literally. Thoroughness and emphasis boosters such as "Be maximally thorough" and "CRITICAL: YOU MUST ALWAYS…" can lead to verbosity and extra tool calls. Mandatory procedures and scratchpad scaffolds such as "think step by step in a scratchpad" can stack on top of native reasoning.